A market research product has a home-made relay: one agent gathers sources, then a script in its sandbox calls the Claude API to hand the material to a second agent that writes the report. That handoff call is on the team's list of calls to move.

Claude Managed Agents (beta) offers multiagent orchestration as a possible replacement for calls from a `limited` sandbox that pass work between agents. It fits only under two conditions:

- The agents can run in the session's organization, the one that runs the session.
- The agents can safely share one sandbox, its files and its vault credentials.

If either condition fails, the team picks another migration option. A narrow custom tool run by its application suits results needed during the session, and other calls can come from its own machine, CI or servers.